Thinking titles are the Claude API option for showing status while a thinking summary has not yet arrived. They matter on Claude Opus 5.6 (`claude-opus-5-6`) and Claude Sonnet 5.6 (`claude-sonnet-5-6`). On these two models, a streamed request with `display` set to `"summarized"` receives the summary only after the reasoning ends. Code that prints `thinking_delta` text therefore prints it after a pause, and thinking titles give the application a way to show status during that pause.